**Eight of the first ten correct, at several seconds each**

An accuracy of 0.8000 after 10 questions and an average pace of about 4.5 to 6 seconds per question describe the early part of a 100-question grading run. The accuracy is a running figure, printed while the work continues, so it is not the final score. Both numbers belong to the recorded summary-indexing end-to-end evaluation in the Claude Cookbook "Retrieval augmented generation" guide (July 2024), which paired Claude 3 Haiku as generator with Claude 3.5 Sonnet as judge. A re-run on current models should yield other values.